**The ZDR lockdown "leaves synchronous inference available," so it should be the only policy my Claude Platform on AWS app role needs, correct?**

No. "Leaves available" means the policy doesn't block synchronous inference; it doesn't grant it. The Zero Data Retention (ZDR) lockdown has a single `Deny` statement on `CreateBatchInference` and `CreateFile`, and a Deny-only policy confers no permissions. A role carrying just that policy can't call `POST /v1/messages`.

Add an Allow policy beside it. One choice is the managed `AnthropicInferenceAccess`. A narrower one is a custom single-workspace policy allowing `CreateInference`, `CountTokens`, `GetModel`, `ListModels` and `GetWorkspace` on the workspace ARN. That custom policy assumes SigV4; with an API key, also allow `aws-external-anthropic:CallWithBearerToken` on `Resource: "*"`.